# The user profile object returned at creation

A user profile is the Claude API's record of one end customer of a platform. When a call to Create User Profile (`POST /v1/user_profiles`, listed among the beta endpoints) succeeds, the status is HTTP 200 and the body is the new profile. Its `type` field reads `"user_profile"`, and the `id` in Anthropic's example, `uprof_011CZkZCu8hGbp5mYRQgUmz9`, has the prefix `uprof_`.

That example was sent with no user-profiles beta header, and its response has twelve top-level fields. They can be read in three groups:

- Identity and time: `id`, `type`, `created_at`, `updated_at`.
- The platform's description of the customer: `access_type`, `external_user_details`, `metadata`, `name`.
- Standing: `enforcement_actions`, `enforcement_status`, `policy_attestations`, `programs`.

The `external_user_details` object comes back complete, whatever the request supplied. In the example the request gave five of its fields, and the two it omitted are returned as `null`:

```json
"external_user_details": {
  "account_status": "active",
  "country": "US",
  "email_hash": null,
  "entity_type": "business",
  "name_hash": null,
  "onboarded_at": "2024-11-02T08:15:00Z",
  "reference_id": "user_12345"
}
```

These details are as the platform states them; Anthropic does not verify them.

The example profile has no enforcement against it. It shows `"enforcement_actions": []` and `"enforcement_status": "unrestricted"`, the status that applies while no enforcement action is open. Both `created_at` and `updated_at` read `2026-03-15T10:00:00Z`. The `policy_attestations` map is `{}`, with one caution: without the `platform-efs-attestation-2026-11-05` beta header, that map can be `{}` whatever the profile holds.